The ID and domain check is a manual step in preparing a Claude Enterprise MCP tunnel deployment. The engineer asks an Owner to compare the tunnel ID and domain in the deployment's config file with the values on the tunnel's page in claude.ai. For Helm the file is `values.yaml`, and for Docker Compose it's `.env`. The step exists because the tunnel stack's setup component can't detect a wrong domain.